**How `claude plugin marketplace update` treats a pinned `ref`**

`claude plugin marketplace update` in Claude Code respects the `ref` a marketplace was added with. A `ref` is the suffix in forms such as `owner/repo#ref` or `owner/repo@ref` given to `claude plugin marketplace add`. When that `ref` is a branch or tag, the update moves the marketplace to the latest commit of the ref. It does not switch to the repository's default branch.

```bash
claude plugin marketplace add owner/repo#ref
claude plugin marketplace update your-marketplace
```